A print shop's agent asks the shop's own backend to run a large batch of flyers. A customer hits stop, and the session history shows an error result for that call, although the backend never sent one and the printer is still going.

In Claude Managed Agents (beta, header `managed-agents-2026-04-01`), a session with async tools can give a call an error result that the application didn't supply. This happens when:

* the server closes the call, for example at an interrupt;
* the call is denied;
* a built-in or MCP call fails.

The customer's stop fits the first case. If the call's work must not continue, the developer has to stop it in their own code. The print shop's backend should watch for such a result and cancel the flyer job itself.